**Odd one: my service has an assumed role, yet the Claude Platform on AWS client seems to sign as some other identity. How does it pick?**

It walks the standard AWS credential precedence chain, and your role sits at the bottom of it. The order is:

1. Credentials passed explicitly as constructor arguments.
2. The environment variables `AWS_ACCESS_KEY_ID`, `AWS_SECRET_ACCESS_KEY` and `AWS_SESSION_TOKEN`.
3. The shared profile.
4. An assumed role or instance metadata.

Anything higher in that list takes priority over what is below it. Check whether your code passes credentials to the client, whether the process environment holds leftover access keys, and whether a shared profile exists on the machine. Remove the higher-priority source and the Claude Platform on AWS client will reach the assumed role or instance metadata.